**Arguments of a tool marked as a global entry point**

A tool marked as a global entry point, which lets people open an MCP App from Claude's Artifacts page without asking for it, should treat every input as optional. When its arguments are `{}`, the app should show a useful starting state. Claude can also choose a value for an optional input, so the presence of a value doesn't prove that the user chose it. A tool with no required inputs can declare this schema:

```json
"inputSchema": { "type": "object" }
```